`agent_identity.direct.audiences` needs a check in the old release's configuration when rolling back a self-hosted Claude Managed Agents server that uses workload authorization grants (beta). It must not contain any authorization server's issuer URL or token endpoint. An authorization server is the service that trades grants for OAuth access tokens. If either value were listed, an MCP server could offer an agent token there as a grant.